**Our connector only works for people on our paid tier. Is there a spot in Claude's submission form to say so? And who gets told about review progress?**

Two steps of the Connectors Directory developer portal cover this. The Use cases step asks what users need before they can connect, such as accounts, plans, or other setup, and your paid tier belongs there. The same step asks for the connector's primary use cases and whether it reads data, writes data, or both.

The Company step comes next. It takes your company name and website, plus a primary contact for review updates. Name the person who should hear about the review as that contact.